**I use Claude at work through Claude Enterprise, and I figured only admins get to see spending numbers. Am I wrong?**

Spending numbers aren't limited to admins. Anthropic said on July 2, 2026 that Claude Enterprise admins can extend usage visibility to individual users. That view covers cost, breakdowns by product and by model, and progress against spend limits, and its purpose is that no one hits a surprise cutoff. Users can also see their own usage trends over time, including which products, models and skills they rely on most and how that activity adds up in spend. Since extending this visibility is the admin's choice, your admin is the person to ask if you don't see it.